**One authorization server guards everything on `https://tools.example.com`. For workload authorization grants on self-hosted Claude Managed Agents, must I list each MCP path?**

No. In an entry of `agent_identity.wag.authorization_servers`, the `urls` field holds URL prefixes of the MCP servers that the authorization server protects, and a prefix with no path covers every path. So `https://tools.example.com` is enough for that host.

A prefix still matches only on the same scheme, host, and port, so an MCP server at `https://tools.example.com:8443` needs a prefix of its own. A prefix that includes a path matches whole path segments. Both `urls` and `issuer` are required, and `issuer` must be the exact issuer URL from the authorization server's metadata.